Backing off helps a Go client that has sent the Claude API too many requests, but a wrong model ID is a non-retryable failure. The Go SDK reports the two situations through `StatusCode` on `*anthropic.Error`, obtained with `errors.As`. The bad model ID or resource shows up as 404, and the back-off-and-retry situation as 429, unless that 429 reflects a monthly spend cap, which is non-retryable too.

```go
if apierr.StatusCode == 404 {
    return err // correct the model ID or resource
}
```